A logistics developer is designing a Claude Code plugin that reacts automatically to events, talks to an outside shipping API, and lets each dispatcher store preferences. He asks what he will have to decide for these three parts.

Phase 3 of the plugin-dev command `/plugin-dev:create-plugin`, Detailed Design & Clarifying Questions, names the open points by component type. Hooks, the event-driven automation, need a choice of events, a decision on whether they are prompt-based or command-based, and validation criteria. MCP, the Model Context Protocol integration with external services, needs a server type, an authentication approach and a set of tools. Settings, the user configuration kept in `.local.md` files, need their fields, a split into required and optional, and defaults.

Claude presents these questions in one section per component type and waits for the developer's answers before implementing.